**Listing outside hosts before moving an agent to your server**

An agent works in a Git repository and calls an MCP server that uses OAuth credentials. Moving it to a self-hosted Claude Managed Agents server starts with writing down the hosts involved: the Git host, the MCP server's host and the OAuth token endpoint's host. If it's the example agent from the hosted GitHub guide, add `api.githubcopilot.com` to the list. The Git host gets allowed in the server's settings, and the remaining hosts go on the allowlist for MCP servers.